# Writing a federation rule for GitHub Actions pushes to main

A federation rule tells the Claude API which identity tokens may act as which service account. With the Anthropic Terraform provider, this rule admits workflow runs started by a push to one repository's main branch. It refers to an issuer, a service account and a workspace defined elsewhere in the configuration.

```hcl
resource "anthropic_federation_rule" "deploy" {
  name      = "research-deploy"
  issuer_id = anthropic_federation_issuer.github.id
  match = {
    claims = {
      repository_id       = var.github_repository_id
      repository_owner_id = var.github_repository_owner_id
      ref                 = "refs/heads/main"
      event_name          = "push"
    }
  }
  oauth_scope = "workspace:developer"
  target = {
    service_account = { service_account_id = anthropic_service_account.ci.id }
  }
  workspace_id = anthropic_workspace.research.id
}
```

Matching is done on claims because GitHub Actions has more than one format for the token's subject.

Both ID variables are declared as strings, although their contents are numeric. One command retrieves them, printing the repository's ID first and the owner's second:

```bash
gh api repos/example-org/research-agents --jq '.id, .owner.id'
```

Substitute your repository's full name for `example-org/research-agents`.

The resulting token is limited twice. It receives only what the rule's `oauth_scope` and the service account's `organization_role` both permit, and that role is `developer` unless the optional argument is set. Since the scope here is `workspace:developer`, the workflow can run Terraform against resources inside the workspace. It cannot manage organization resources, a group that includes the workspace itself, the service account, the issuer and this rule.